**Self-check: five questions on Anthropic's analytics APIs, with answers**

**1. Write a cURL call to the Claude Code Analytics API.**
The Console Admin API key travels in the `x-api-key` header:

```bash
curl "https://api.anthropic.com/v1/organizations/usage_report/claude_code?starting_at=2025-09-08" \
  -H "anthropic-version: 2026-10-21" \
  -H "x-api-key: $ANTHROPIC_ADMIN_KEY"
```

**2. A Claude Enterprise organization wants weekly active users and pending invites. Where are they?**
They are in the activity summaries of the Claude Enterprise Analytics API, which report organization-level daily, weekly, and monthly active users, seat counts, and pending invites. The same API breaks down adoption of classic projects, the new projects experience, skills, and connectors.

**3. What does user activity in the Claude Enterprise Analytics API contain?**
It contains daily metrics for each user. Chat metrics cover conversations, messages, projects, files, and artifacts. Claude Code metrics cover sessions, commits, pull requests, lines of code, and tool actions. Chat and Cowork unified (chat activity and Cowork sessions) and other Claude products are included as well.

**4. True or false: everything under `/v1/organizations/analytics/` is legacy.**
False. Only `usage_report`, `cost_report`, `user_usage_report`, and `user_cost_report` are legacy, and they are still supported. A new cost or usage integration should use the Usage and Cost Analytics API.

**5. Match each need to its tool: (a) raw activity events for auditing, (b) browsing adoption data without code.**
Need (a) belongs to the Compliance API, which handles governance and auditing cases such as individual user actions, raw activity events, and conversation content. Need (b) is met by the Analytics dashboard in claude.ai, found at https://claude.ai/analytics/activity.